At an online shop, a developer's Python agent can publish price changes, but the manager who signs off on them may be away for hours. Keeping a callback waiting that long is the developer's current workaround, and she wants to put the call aside and come back to it.

The Claude Agent SDK supports this in a `PreToolUse` hook, a callback that runs on a tool call request. Besides `"allow"`, `"deny"` and `"ask"`, `permissionDecision` accepts `"defer"`:

```python
async def hold_for_later(input_data, tool_use_id, context):
    return {
        "hookSpecificOutput": {
            "hookEventName": input_data["hook_event_name"],
            "permissionDecision": "defer",
        }
    }
```

When the hook returns `"defer"`, the turn ends with a result message whose `stop_reason` is `"tool_deferred"`, so the call can be resumed later. Her app looks for that `stop_reason` to recognize a deferred call. If another `PreToolUse` hook returns `deny` for the same call, `deny` takes priority over `defer`.